**Only our marketing team should get Cowork. I assume I leave it off for the organization and switch it on in their custom role?**

That setup would leave everyone without it. In a Claude Enterprise organization, the organization-level toggle for a feature works as a main switch. When it's off, no one can access the feature, whatever their role grants. The toggle has to be on even when only some members should have the feature, and custom roles then decide who gets access underneath it. Have an Owner enable Cowork at the organization level, then grant it in the custom role assigned to the marketing group. Custom roles only govern members whose role is set to "Custom."